**Q: Did DXC's Claude-based workers' comp app get everything right on its own from the start?**

No. DXC Technology's workers' compensation Smart App, a single-job agent running on Claude, was 80% right on the first pass. The remaining 20% of decision-making went to claims experts, and their review further trained the model, according to Anthropic's customer story about DXC. The app dealt with pre-injury average weekly earnings, a highly regulated figure that averages 52 weeks of gross earnings and determines an injured worker's payments during recovery. Human experts therefore stayed part of the process after the working version was stood up in eight hours.